A lawyer inherits a dispute from a colleague on leave and opens the timeline cold. Before reading any entries, he wants to know how old it is, how much material went into it and what theory shaped it.

The header of the working chronology, as defined by the chronology skill in Anthropic's claude-for-legal litigation-legal plugin, records these details:

```markdown
**Matter:** [slug]
**Mode:** matter | documents
**Built:** [YYYY-MM-DD]
**Sources:** [N] documents across [source types]
**Entries:** [N] ([N] 🔴 / [N] 🟡 / [N] ⚪)
**Pivot fact:** [one sentence]
**Privilege posture:** A-cleared | B-mixed | C-aborted
**Flagged entries:** [N] 🔒
```

The entry counts break down by significance tag: 🔴 Key, 🟡 Relevant and ⚪ Background. The final line, counting entries that carry the 🔒 privilege flag, appears only when the posture is B-mixed, the one posture under which entries receive individual privilege flags. Under the other two postures he will not see it.